# Pull request description: retire the temporary proxy entry in our MCP tunnel chart values

**Product:** Claude Enterprise MCP tunnel, installed with Helm and currently running.

**Background.** An earlier pull request routed the tunnel client, the component that connects to Anthropic, through our HTTP forward proxy. It listed the proxy under `networkPolicy.egress.mcpServers` in the chart's egress policy. That entry was always meant to be temporary: it was change one of two, and the pods could still reach Anthropic directly. This pull request is change two, which removes that direct route.

**Edits to `values.yaml`.**

1. `networkPolicy.egress.anthropic` now holds the forward proxy's IP ranges and port.
2. The forward proxy is gone from `networkPolicy.egress.mcpServers`. The entries for our MCP servers are untouched, because the proxy is the only thing that comes out of this list.

**Precondition.** No step of this change starts until every pod is shown to use the forward proxy. After the earlier rollout ended and no old pod remained, I ran the tunnel client's `doctor` command on each pod. On all of them, both `relay.anthropic.com` hostnames had a `path` line naming the proxy and an `auth` line starting with `OK`. I made the edits only after that result, since a pod that still connects directly would lose its connection when the route closes.

**After merge.** Editing the file is two steps out of three. The third is to apply the change to the running tunnel stack, and I will do that once this is approved. The ticket stays open until the change has been applied.

**Reviewer focus.** Please compare the IP ranges and port with the values from the network team, and confirm that the diff removes only the forward proxy from `mcpServers`.